**Q: We zeroed out retention in our Helm values for a rollback of self-hosted Claude Managed Agents on Kubernetes. Which files and chart do I touch to undo that?**

Use the sandbox values files and the sandbox chart of the release that's running now. Proceed only if you're on a release later than 0.17.x and your usual idle limit has passed since any database restore.

Copy the session files that you want to keep first, because sessions past the limit can lose their `/workspace` files within minutes. Then, set `dispatcher.retentionDays`, the idle cleanup limit, to the values that you wrote down. From that release's archive, apply the change to each environment, using its own Helm release name, namespace, and values file:

```bash
helm upgrade cma kubernetes/chart --namespace cma -f cma-values.yaml --wait
```